Before any student brings a real client matter to the plugin, and before the professor interview itself begins, a law school clinic has four items to confirm. One is its Claude account tier and the data-handling terms. Another is consent and disclosure to clients about AI use. The third is treatment of privileged and confidential material, and the fourth is whether a practice area calls for heightened confidentiality. Confirmation involves the supervising attorney and the school's IT / ethics office. These are the ethical preconditions of `cold-start-interview`, a skill in the `legal-clinic` plugin of Anthropic's anthropics/claude-for-legal repository.